Before scheduling two weeks of work, an engineering lead at a sportswear brand in Milan checks a plan: have the secrets manager push the order-system key to Claude in Slack automatically. The brand's Claude organization stores its data outside the US.

That detail decides the plan. The key would be a credential in a Claude Tag Bundle, which holds credentials for outside services, and the automation would add and rotate it through the Claude Tag API (beta, Claude Enterprise organizations only). Some organizations can't add or update credentials through that API. They are called organizations with restricted changes, and they include ones that store data outside the US.

Rotating a secret is an update, so the restriction covers both the first push and every later one. Data location is one case in that group, so any team should confirm its own status before building.